**The ⋯ menu on a design system's row**

The **⋯** menu in **Settings > Design systems** manages a design system that a user added from a folder in Claude Desktop on third-party (3P). A design system is a folder of brand files, such as colors, type and logos, that Claude applies to designs and slides. The menu sits on the design system's row and has three items: **Update**, **Set as your default**, and **Remove**. Design systems that the organization provides are different, since users can't update or remove those.